**I ran my custom tool for a Managed Agents session and have a string. What's the exact shape for handing it back?**

Send a `user.custom_tool_result` event through `client.beta.sessions.events.send`, the same method used for user messages in Claude Managed Agents (beta). With the Python SDK, where `event` is the `agent.custom_tool_use` event that requested the tool and `result` is your string:

```python
client.beta.sessions.events.send(
    session.id,
    events=[{
        "type": "user.custom_tool_result",
        "custom_tool_use_id": event.id,
        "content": [{"type": "text", "text": result}],
    }],
)
```

The `custom_tool_use_id` field takes `event.id`, the ID of that `agent.custom_tool_use` event, which ties your answer to the call. The `content` field is a list, so wrap the string in a text block as shown.